**Custom tool definition: `name`, `description`, `input_schema`**

A custom tool for the Claude API is a dict with three keys. `name` identifies the tool, `description` says what it does, and `input_schema` is a schema for its arguments, with `type`, `properties` and `required` entries. In the Anthropic Python SDK, a list of these dicts is passed in the `tools` parameter. The example defines one tool with a single required string argument.

```python
get_policy = {
    "name": "get_policy",
    "description": "Retrieve the policy bound to a claim.",
    "input_schema": {
        "type": "object",
        "properties": {"claim_id": {"type": "string", "description": "Claim ID"}},
        "required": ["claim_id"],
    },
}
```